**If the recovery window for a replaced refresh token is 30 seconds, why does Anthropic's refresh sample give up on retrying after only 4?**

The Python version of the full Linked billing refresh sample (Claude Platform OAuth beta) sets these limits:

```python
import httpx2  # comes with the Anthropic SDK

REQUEST_TIMEOUT = httpx2.Timeout(10, connect=2)
SECOND_REQUEST_DEADLINE_SECONDS = 4  # keep this under the 10-second read timeout
```

It allows 2 seconds to reach `auth.claude.com` and 10 seconds for the answer, and a second request goes out only within 4 seconds of the first. That deadline does two jobs. The retry has time to arrive before the 30 seconds run out, after which a replaced token ends the connection. The deadline also falls inside the 10-second wait, so a request that timed out, and might still be running, is never resent.